**When an overriding method has nothing to override**

A class that implements a Zoom Windows SDK interface may mark a method `override` even though the interface has no matching method. This happens when the signature differs from the base class version, or when the method is missing from the interface, most often because conditional compilation left it out. The compiler then reports that the method "did not override any base class methods", under the code C3668. This diagnosis comes from the build-errors troubleshooting guide for the Windows Meeting SDK in the Zoom plugin of Anthropic's knowledge-work-plugins repository.